Rosa, a bookkeeper, sent a direct message to the AI assistant in Slack and saw an error. When a coworker came over to look, the conversation showed no trace of it, and Rosa hadn't noted the wording.

This matches how Claude Tag, the feature that brings Claude into Slack, behaves when a restricted compliance configuration such as Zero Data Retention (ZDR) blocks it. In a DM with Claude, on the Claude app's **Home** tab, and in Slack's assistant panel, the message reads:

> Claude in Slack is not available for your organization

In a DM and in the assistant panel, the message is shown only to the user and isn't kept in the conversation. The **Home** tab continues to show it, so Rosa can open that tab to read it again. In a DM or on the Home tab, the message concerns the organization her own Claude account is connected to.